**What `managed-agents-2026-04-01` covers**

`managed-agents-2026-04-01` is the beta header under which Claude Managed Agents session operations are offered. Those operations act on a session that already exists: retrieve, list, update, archive and delete. Their status is beta on each of four platforms, namely the Claude API, Amazon Bedrock, Claude Platform on AWS, and Claude Models on Google Cloud (Anthropic managed).